Anthropic's egress ranges matter when an OAuth authorization server restricts callers by source IP. With MCP tunnels on Claude Platform (research preview), Anthropic's back end has to call the server's `/token`, `/register` and discovery endpoints, and OAuth flows fail if the allowlist blocks those calls. Allowlisting the egress ranges is one fix. The other leaves the allowlist alone: route the backend-to-backend OAuth calls through the tunnel, and keep the browser-facing `/authorize` endpoint on the existing public hostname.